**Q: We haven't settled on covariates yet. I believe the template in Anthropic's clinical-trial-protocol skill lets us leave them for the analysis plan as long as we say so. True?**

True. Section 9.4.1 (General Approach) of `FDA-Clinical-Protocol-Template.md` in anthropics/healthcare suggests indicating whether covariates will be pre-specified in the protocol's own analysis subsections or later in a Statistical Analysis Plan (SAP). The same subsection suggests stating whether checks will be performed on the assumptions underlying the statistical procedures, such as normality. It also suggests saying whether any corrective procedures will be applied, with transformation and nonparametric tests as examples. These points are offered as a guide, to be addressed as appropriate.